**Glossary: terms a Java developer meets when calling the Claude API**

These entries describe how each term applies to the Anthropic Java SDK (`com.anthropic:anthropic-java`).

**Beta feature.** A capability offered before general release so that Anthropic can collect early feedback and test new functionality. Most beta API features, though not necessarily all, are reached through `client.beta()`, as in `client.beta().messages().create(...)`.

**Beta header.** The value that switches on one particular beta feature. Going through `client.beta()` is only half of a beta call; the header has to be added too, with `.addBeta()` on the message parameters builder.

**`JsonField<T>`.** The type in which the SDK represents fields, in place of a plain `T`. It distinguishes an absent value from an explicitly null one, lets the SDK validate a response lazily against the expected shape, and allows the use of undocumented API functionality.

**SemVer.** The Semantic Versioning 2.0.0 conventions, which the SDK package generally follows. Two kinds of backward-incompatible change may still ship in a minor version: changes to library internals that are technically public but neither intended nor documented for external use, and changes not expected to affect the vast majority of users in practice.

**Span.** A unit of OpenTelemetry trace data. The SDK emits one span for each request it sends, and those spans can be forwarded to an observability platform.

**Tracer provider.** The OpenTelemetry component that the application registers. Registering one is the condition under which the SDK emits its spans.